`/km/kbs/{kbId}/articles/{articleId}` addresses a single article in the Zoom Virtual Agent Knowledge Management API. Three HTTP methods work on this path, each with its own operation ID, as recorded in the Virtual Agent reference of the partner-built Zoom plugin for Claude:

```
GET    /km/kbs/{kbId}/articles/{articleId}   GetArticle
PUT    /km/kbs/{kbId}/articles/{articleId}   UpdateArticle
DELETE /km/kbs/{kbId}/articles/{articleId}   DeleteArticle
```

GET retrieves the article, PUT updates it, and DELETE deletes it.